Reading organization details from Python means sending a GET request to /v1/organizations/me, a path that ends in the fixed word `me` instead of an ID placeholder. The Anthropic Python SDK represents the response as an `OrganizationInfo` object. The method that makes this request is `retrieve`, called directly on `client.organization` with empty parentheses, where `client` is the SDK client.

```python
info = client.organization.retrieve()  # OrganizationInfo
```